**Q: My MCP tool wants "CA" rather than "California". Can I say that in the tool definition in TypeScript?**

Yes, through the tool's `inputSchema`. In the TypeScript SDK for the Model Context Protocol (MCP), version 2.0.0 or higher, `inputSchema` is a zod object that can both constrain and describe each argument. The `get_alerts` tool in the weather server tutorial covers exactly your case: `.length(2)` limits `state` to two characters, and `.describe()` explains that the value is a two-letter US state code.

```typescript
import * as z from "zod/v4";

const inputSchema = z.object({
  state: z
    .string()
    .length(2)
    .describe("Two-letter US state code (e.g. CA, NY)"),
});
```

Pass the object as the `inputSchema` field of the config in `server.registerTool()`. The async handler then receives the argument, as in `async ({ state }) => { ... }`.